**What reps do not tighten**

Reps, the repeated runs of each prompt in an eval of a Claude-powered app, reduce only the noise that they re-sample. Some runners build a generated artifact once and then reuse it for every rep. In that design the build never runs again, so the artifact's build variance is left untouched no matter how many reps are added. When planning a hill-climb, check whether the runner rebuilds the artifact per rep before counting on reps to cover that noise.